Speech bubbles in a comic-strip maker should appear empty, fill with Claude's dialogue and then lock in place. The developer reads the raw HTTP stream and currently guesses with a timer when a bubble is finished.

The Claude Messages API marks those three moments itself when the request includes `"stream": true`. A text block opens with `content_block_start`, whose `content_block` has type `text` and an empty `text` string. The words come in `content_block_delta` events, where `delta` has `"type":"text_delta"` and a `text` field. `content_block_stop` closes the block.

```
event: content_block_start
data: {"type":"content_block_start","index":0,"content_block":{"type":"text","text":""}}

event: content_block_delta
data: {"type":"content_block_delta","index":0,"delta":{"type":"text_delta","text":"Hello"}}

event: content_block_stop
data: {"type":"content_block_stop","index":0}
```

The app draws the bubble on the start event, appends each `delta.text` as it arrives, and locks the bubble on the stop event.